Text pulled in through a Claude connector carries no Microsoft Purview sensitivity label in Anthropic's Compliance API, and neither does a Word or PowerPoint file in a chat where code execution is off. Such content gets to Claude only as text. For other chat uploads, a Claude Enterprise organization that receives this beta feature has three places to look for upload-time labels: the response of Get file metadata, each `files` entry returned by Get chat messages, and the Activity Feed's `claude_file_uploaded` activity.